**The Claude Security plugin: an overview**

The Claude Security plugin for Claude Code looks for vulnerabilities in a codebase by running several Claude agents inside a Claude Code session. When the target is a whole repository, the default run has agents map the architecture, hunt for vulnerabilities, and review every finding independently, and only then is the report written. Point the plugin only at code that you own or have permission to test.

A scan does not have to cover everything. The plugin can limit itself to a set of changes: the diff of a branch, the diff of a pull request, or one commit. After the report exists, you choose which findings to act on, and the plugin turns those into patches. Reviewing and applying the patches is left to you.

There are three places to run a scan. Inside a Claude Code session, it uses whichever models you have access to in Claude Code. From a shell, the entry point is the `claude-security` command. In GitHub Actions, you add the plugin's job to scan pull requests. The place determines who pays: session and shell scans count toward your own usage, and a GitHub Actions scan counts toward the account that owns the job's model credential.

The plugin itself makes no model calls, so a scan in your session needs no separate API key and no provider setting. The agents that hunt for vulnerabilities, verify findings, and write and review patches all run on the session's model. To use a different one, run `/model` before starting the scan. A few supporting steps use the `sonnet` model alias instead of the session's model.